**Q: I've read through a few of the self-hosted sandbox demos. In the Modal one, what exactly happens between Anthropic calling my endpoint and a Sandbox appearing?**

In the claude-quickstarts Modal demo, the Modal app `modal_sandbox_webhook.py` handles that stretch in four steps. It receives Anthropic's `session.status_run_started` webhook. It verifies the delivery with `client.beta.webhooks.unwrap()`. It then drains the work queue of the self-hosted environment, which is a queue of sessions waiting to run on your own infrastructure, using the SDK poller:

```python
client.beta.environments.work.poller(drain=True, auto_stop=False)
```

Finally, it starts one Modal Sandbox for each session that it claimed from the queue, and `sandbox_runner.py` takes over inside that Sandbox.